**No text box anywhere in our Claude feature, only a dropdown and a Generate button. How does that classify?**

That design has limited instructions, provided only you write what Claude is told to do and your product enforces it. On Claude Platform, instructions count as limited when end customers (your own customers) click a button, pick an option, or supply content, and nothing more. One enforced limit, on instructions or on output, is enough to make an offering non-promptable, meaning your product determines what Claude can be used for.

A meeting recap works this way: you write the instructions, people get a summary, and the offering is non-promptable. Adding a chat box or a custom instructions field later means classifying the offering again before the change.